The `(case, rep)` key identifies one repetition of one case in `results.jsonl`, the score file of a `/claude-api build-eval` eval for a Claude app. On restart, the runner skips whatever key already has a row. For that reason an attempt that failed without scorable output must never be written there. Its row would claim the key, so resume would pass over the case forever. The row would also count a plumbing problem, such as a tool exception or grader crash, as a failure of the model. Such attempts go to `errors.jsonl`.